A developer building a warehouse inventory assistant has Claude call her own stock-lookup function, and she wants one Python process to watch the conversation, answer calls and recover after outages. Claude Managed Agents fits: a session emits events, and her client replies to them. The reference custom tool loop for Python needs Python 3.11 or later and `anthropic` 2.19.0 or later. It creates one async client with ten retries and keeps its beta sessions namespace:

```python
from anthropic import AsyncAnthropic

sessions = AsyncAnthropic(max_retries=10).beta.sessions
```

Four methods do the work. `sessions.events.send(session.id, events=[event])` delivers confirmations and tool results. `sessions.events.stream(session.id)` opens the live feed. `sessions.events.list(session.id)` returns the event history. `sessions.retrieve(session.id)` fetches the session so the loop can check its status. She sends the `user.message` before starting the loop.